**How Claude Code reached Stripe's engineers: the rollout in sequence**

Anthropic's customer case study on Stripe describes a deployment of Claude Code, Anthropic's coding assistant, that went through five stages.

**Stage 1: The requirement.** Stripe needed a CLI-native coding assistant, meaning one that runs from the command-line interface, and it had to meet enterprise security requirements.

**Stage 2: The block.** Security concerns initially stopped the deployment. Supply chain attacks are a real concern, and random JavaScript packages on corporate laptops posed an unacceptable risk, so engineers could not simply install whatever they wanted.

**Stage 3: Two to three months of joint work.** Scott MacVicar, who runs Stripe's developer infrastructure group, worked directly with Anthropic on an enterprise binary version of Claude Code. Testing and iteration produced a signed binary that bypassed the npm dependency chain, the set of JavaScript packages behind the security concerns. That binary could be deployed safely across the organization.

**Stage 4: Internal distribution.** Stripe built its own distribution mechanism. MacVicar described the result: "It's pre-installed on everyone's laptop. It's pre-installed on everyone's development box. It's pre-configured with the rules, the tokens, the authentication." Nobody has to create an account or read through configurations.

**Stage 5: Company-wide availability.** Claude Code was enabled for 1,370 engineers with a zero-configuration setup that works immediately on every developer's machine. It found its niche among developers who wanted a capable assistant inside their existing command-line workflows and did not want to switch editors to get one.